An "edit your earlier message" button is a risk for a Claude API application that resends past thinking blocks. Once the history differs from what was originally sent, the replay can be rejected. With preserved thinking, that happens on Claude Haiku 5.5, Claude Sonnet 5.5, Claude Opus 5.5, Claude Mythos 5.1 and Claude Fable 5.1. No account is exempt when the model is Claude Sonnet 5.6, Claude Opus 5.6, Claude Mythos 5.2 or Claude Fable 5.2. The failure is an HTTP 400 with the text `Invalid signature in thinking block ... bound to a different conversation`.